A deputy director at a benefits agency hears that an AI model can both spot security flaws and write the repairs. She asks her systems lead whether the agency's engineers could step out of the process.

Anthropic's own position is that they remain necessary. In its November 30, 2026 announcement of Claude Mythos 5.2 in AWS GovCloud (US), Anthropic says that Claude Mythos can find vulnerabilities and draft fixes, but that it takes people who know their systems to do three things: verify the findings, decide what matters most, and approve each fix.

The systems lead can explain the division of labor that way. The model supplies findings and draft fixes, and the agency's engineers confirm, rank and approve them. Anthropic adds that this human work grows as the volume of findings grows.